A genomics lab keeps a pool of throwaway virtual machines so that Claude can unzip sequencing files, run scripts and write result tables. A separate home-made program calls the model again and again until the job is done. The lab's programmer wants to stop maintaining both pieces.

Claude Managed Agents, in beta, supplies both and keeps them in different places. Each session, meaning one run of a saved agent configuration, is given a container as the agent's workspace. The container is where tools execute: bash commands, file operations and code. The agent loop does not run inside it; the loop runs on Anthropic's orchestration layer. For the lab, the unzipping and scripts happen in the session's container while Anthropic drives the loop. SDK calls on `client.beta.agents.*` and `client.beta.sessions.*` send the `managed-agents-2026-04-01` beta header automatically.